**Versioning Agent Skills: four parts and the failure each one addresses**

A custom Agent Skill, meaning a `SKILL.md` file plus any bundled resources, can exist in several versions once it is uploaded through the Skills API. An enterprise strategy for handling those versions has four parts.

The first is *pinning in production*. The `version` value is optional, and leaving it out selects the latest version. Any member of the workspace who uploads a new version therefore changes, immediately, what unpinned production agents run. Naming a specific version in production requests removes that path.

The second is *latest versions in development and testing*. The behavior that is hazardous in production is useful here: an environment that follows the newest upload exercises each change and validates it before promotion to production.

The third is a *rollback plan*. A version can be promoted and later fail evaluations in production. For that case the previous version is kept as a fallback, and the response is to revert right away to the last known-good version.

The fourth is *integrity verification*. Checksums are computed on reviewed Skills and checked again at deployment time, and commits in the Skill repository are signed to ensure provenance.

Consider a Skill that generates finance reports. Its author uploads a revision; the test environment picks it up as the latest version, while production stays on its pinned version. After promotion, an evaluation in production shows missing data, and the team returns the pin to the version that it retained.